**Q: What happens to the bid advice from Claude for Manufacturing's intake skill when plant data is unavailable?**

The `customer-inquiry-intake` skill spells out three cases for its bid/no-bid recommendation on an RFQ (request for quote), and in each one it tells Claude to state the gap.

Without a capability profile, the recommendation is constraint-free and says so, since manufacturability cannot have been checked against a profile that was not there.

If closed-work-order cost from the ERP is missing, scoring uses capability and dates alone and says so, because no actual-cost comparable is available.

Where there is no prior quote history, Claude is to state that there is no precedent to compare against. The absence is not to be read as meaning the part is new.